**What a listing tells you about each Code Artifact**

For every Artifact it lists, the Claude Compliance API reports identity, ownership, visibility and history. The identifier, kind and current title are in `id`, `artifact_type` and `name`. The organization and owner are in `organization_uuid`, `owner_user_id` and `user`. Who can view the Artifact is in `read_mode`, and the version a permitted non-owner would render is in `published_version_id`. The last update time is `updated_at`, and recently published versions are in `versions`. Together these make up each element of `data` in the response of List Code Artifacts, `GET /v1/compliance/apps/code/artifacts`.